**Tool is enabled, yet nothing gets through**

*Terse version: multiagent Claude Managed Agents session, roster agent has `web_fetch` on, 100% `url_not_allowed`. Shouldn't a misconfigured tool just disappear?*

It stays available. Compare the `allowed_domains` lists on the path to that thread: the roster agent's own, each calling agent's, and the coordinator's. Allow-lists intersect, so one cause of this symptom is lists with no overlap. If the coordinator allows only `docs.example.com` and the roster agent allows only `arxiv.org`, no host satisfies both, and every `web_fetch` or `web_search` call fails with `url_not_allowed`. The tool's description tells the model about the situation.

Avoid it by keeping each roster agent's allow-list inside the coordinator's. In this example, the coordinator's list needs `arxiv.org` as well.